**Q: Security reviewer here. Reg Monitor pulls text from outside sources. Which component touches it, and what can that component do?**

Only the `feed-reader` worker touches it. Reg Monitor, the Managed Agent template in Anthropic's claude-for-legal repository, treats regulatory feed content as untrusted input, and that covers Federal Register entries, agency RSS posts and paid feed alerts. It uses three-tier isolation, and `feed-reader` is the single tier that handles untrusted documents. Its tools are limited to `Read`, `Grep` and `WebFetch`, and it has no connectors. What it passes on is length-capped, schema-validated JSON. The other two tiers, `materiality-filter` with the orchestrator and `digest-writer`, do not touch the untrusted documents.